REVIEW.md in anthropics/anthropic-sdk-java has a rule about lists that duplicate generated code. It flags as Important a hand-written list of fields, variants or names that generated code also carries, under two further conditions: a missed member would cause a bug, and there is no tripwire test. Reviewers of the Anthropic SDK for Java report such a list just as they report functional bugs.